Merch Maker is a plugin listed on the Claude marketplace at claude.com/marketplace/plugins/merch-maker. Its tagline is "Turn an idea into merch." The plugin designs custom merch together with the user, and the design work takes place directly in the chat. Its listing gives shirts for a team, hoodies for an event and a gift with a logo as examples of what a user might ask Merch Maker to design.